**I expected grader results in the `session.outcome_evaluation_ended` webhook from Managed Agents. Is there a verbose payload setting I missed?**

The thin body is intentional: it carries the event type and resource IDs only. You won't find `outcome_evaluations`, `stop_reason` or credential secrets there, so fetch the resource when the event arrives. With the Python SDK, after `client.beta.webhooks.unwrap()` has returned `event`:

```python
data = event.data
if data.type == "session.outcome_evaluation_ended":
    session = client.beta.sessions.retrieve(data.session_id)
```

`stop_reason` takes a different route, because the session object has no such field. List the session's events and read `stop_reason` from the latest `session.status_idle` event. A value of `budget_reached` means the session paused at its budget.